**Why a citation gives character positions and no page numbers**

Character positions show up in a Claude API citation when the referenced document was supplied as plain text. Each position marks the spot in the text where Claude found a piece of information. Page numbers are what you get from PDF documents. The difference comes from the source in the document block: `application/pdf` leads to page-based locations, and `text/plain` leads to character-based ones. Both forms belong to the citations feature.